A developer holding `roles/claude.user` or `roles/claude.viewer` on Claude Models on Google Cloud (Anthropic managed) cannot open the Claude Console, and most of the Admin API is unavailable on this platform too. To get a Console-only detail such as a workspace ID, that developer asks someone with access. Entry to the Console goes through the Google Cloud console, and among the predefined roles it requires `roles/claude.admin`.